Auditing requests to the Skills API, which handles Agent Skills and Skill versions, relies on the cloud provider's own logs when Claude is used through Claude Platform on AWS. A team on that platform that wants to review those requests needs to enable one log type: data events in AWS CloudTrail.